Control-plane resources on the Claude API are agents, environments, skills, vaults and files. They are relatively static, and they suit the Anthropic CLI (`ant`). Work on them happens once per deploy or ad hoc, not on every task. The typical calls are `ant apply`, `list`, `retrieve`, `archive` and `--debug`.